At a telecom company, a nightly job updates Claude caps for hundreds of employees while a separate dashboard polls for new allowance asks. Each stays at about 40 calls a minute, but both start failing when they overlap.

They are drawing on one budget. The Spend Limits API, which is for Claude Enterprise organizations only, has eight endpoints: four for spend limits and four for spend limit increase requests (members' asks for a higher limit). All eight share a single per-organization rate limit of 60 requests per minute. Requests over that limit return 429 Too Many Requests.

Because the count covers the whole organization and every endpoint, throttling each program separately at 40 allows 80 in total. The developer lowers both rates so that the combined traffic stays within 60 requests per minute, and treats a 429 as a sign to slow down.